An online shop tests its Claude-written product descriptions with a script that resends a request immediately whenever it fails. One run hit a rate limit, the whole batch collapsed, and the results gave no hint of how many requests had been sent.

A zero-delay retry loop multiplies cost invisibly under rate limits, and it can turn one transient 429 into a torn-down batch. On 429 or overloaded errors, an eval runner for a Claude app should do three things:

- Back off with jitter, meaning a wait with some random variation before retrying.
- Cap the number of attempts.
- Record the retry count with the attempt.

Recording the count makes attempts run versus attempts scored visible in the eval data. Otherwise the shop would learn about the extra calls only from the bill.